**Where a buyer finds the full bid comparison**

After bids are compared, the reply gives the buyer a brief summary and the complete text of each draft, while the comparison itself goes to a saved page. That page is ordered in four parts: recommendation and next-step question, table with a Readiness column, expanded drafts, and detail. If writing a file is impossible, the reply carries the whole comparison instead. The page is `sourcing-output/bid-comparison.html`, the single report that Claude for Manufacturing's supplier-quote-request skill saves in place of printing.